**`BetaOutputBehaviorParamOfCreateNew` and the other deleted Go constructors**

`BetaOutputBehaviorParamOfCreateNew` was a beta union constructor whose single argument was `type_`. Claude Go SDK v2 (API version `2026-10-21`) deletes it and three others of the same shape:

- `BetaManagedAgentsEventParamsOfUserInterrupt`
- `BetaManagedAgentsMultiagentRosterEntryParamsOfBetaManagedAgentsMultiagentSelfs`
- `BetaManagedAgentsCredentialNetworkingParamsOfUnrestricted`

For each of the four, write the union as a struct literal and set the matching field to a pointer to the member's empty struct. A user interrupt becomes `BetaManagedAgentsEventParamsUnion{OfUserInterrupt: &anthropic.BetaManagedAgentsUserInterruptEventParams{}}`.